Retention, in the metrics-review skill of Anthropic's product-management plugin, is the percentage of users who started in period X and are still active in period Y. The skill attaches a question to each common timeframe. D1 (next day) asks whether the first experience was good enough to come back. D7 (one week) asks whether the user established a habit. D30 (one month) asks whether the user is retained long-term, and D90 (three months) asks whether this is a durable user.